**We already baked our company's CA into the proxy image. Does an `https://` route in the MCP tunnel still need a TLS setting?**

It does. In the Claude Enterprise MCP tunnel stack, an `https://` route needs one of two `mcp-proxy` settings, and neither is active by default.

For your case, turn on `upstream.tls.include_system_cas`, which defaults to `false`. When it is `true`, the proxy trusts public CAs as well as any CA that you added to the image:

```yaml
upstream:
  tls:
    include_system_cas: true
```

The alternative is `upstream.tls.ca_file`, which has no default. It takes the path of a CA bundle that verifies `https://` routes, and you mount that bundle in the proxy's container.